The finance lead at a language-tutoring startup is building a cost spreadsheet for self-hosted Claude Managed Agents. One row is for the automated review of agent sessions, and the developer filling it in doesn't know which model's prices belong there. His first guess is the model that the tutoring agents run on.

That review is risk detection, the feature of self-hosted Managed Agents that runs checks over sessions. Each risk detection review calls Claude Haiku 5.5, so Claude Haiku 5.5 is the model to put in that row.

The calls travel through the server's inference provider, which bills the startup for them. Anthropic's Model pricing page lists the Claude Haiku 5.5 rates on the Claude API. To compare his estimate with a real figure, he can ask an administrator for the last completed check's cost, shown on the **Risk detection** page.